A VP of product is tired of legal memos that list dangers without saying what to do. He wants choices and an answer.

The `feature-risk-assessment` skill in Anthropic's Product Counsel plugin (`product-legal`, in the `claude-for-legal` repository) presents 2-3 realistic paths in a table:

```markdown
| Option | Description | Risk reduction | Cost |
|---|---|---|---|
| A: Ship as designed | [current plan] | None | None |
| B: Ship with [mitigation] | [change] | [how much] | [eng effort, timeline, UX] |
| C: Don't ship [component] | [scope cut] | [how much] | [product impact] |
```

It then picks one option and acknowledges the trade-off, explaining why it was chosen, what risk remains, why that is acceptable and who accepts it. If the answer is "not my call," the recommendation names who decides and what that person needs to know. A lawyer still reviews the draft.